Ingrid connects her analytics agent to a Model Context Protocol (MCP) server that produces its skill files on the fly. The skill arrives with no file list, and she hopes that browsing its folders will let her verify and lock in its content.

Browsing solves only discovery. In SEP-2640, the MCP Skills Extension (Final, created 2026-04-23), a dynamically generated skill's entry carries `"resources": "dynamic"` in place of a manifest of files and digests. The optional method `resources/directory/read`, callable when the server declares `directoryRead: true`, is how such a skill's files are discovered at all.

It does not supply the integrity that the entry lacks. A dynamic skill offers no content integrity and cannot be content-bound, so approval cannot be tied to its content. Ingrid's host may list the folders to find files, and it MAY also decline to load the skill.